One developer sees an SDK error and a colleague sees an empty `{}`, though both described the same keyless field for Claude structured outputs. The language explains the difference. In Python and TypeScript, the SDK passes the field along as an object whose `properties` is empty, leaving Claude just `{}` to return. In Java and Ruby, the SDK raises an error instead. The field type behind both results is a map, dictionary, or record. Claude 5.5 and earlier models differ on certain rules.